Ibrahim, operations lead at a translation agency, sees on his team's dashboard that Anthropic has asked the company something. The dashboard shows only a label and a date, and nobody knows how to answer.

The instructions are in a field that the dashboard hides. Notices from List Review Notices (`GET /v1/compliance/review/notices`), in the Claude API's beta Compliance API, carry a `kind` and a `message`, which is the text of the notice. When `kind.type` is `question`, the `message` explains how to reply.

Two other kinds work the same way, with a condition. For `warning` (Anthropic warns the organization) and `action_taken` (Anthropic took an action, such as a suspension), the `message` explains how to reply if the notice needs an answer. Ibrahim asks the developer to display `message` in full for all three kinds.